How many old finals are enough to trust a pattern? Priya, a first-year student, found two Torts exams by her professor in the library, while her roommate has seven for Property. She wants to know whether their study plans deserve equal weight.

They don't, by the scale used in the exam-forecast skill of the law-student plugin in Anthropic's claude-for-legal repository. The skill analyzes a professor's past exams and rates "sample confidence" by how many were analyzed. Fewer than 3 is thin, 3-5 is moderate, and 6 or more is strong. The rating appears near the top of the forecast, right after the number of exams.

Priya's two exams earn a thin rating, which the skill links to weaker pattern inference. Her roommate's seven count as strong. One more Torts exam would move Priya into the moderate band.